Kwame administers developer laptops at a logistics firm. He wants coding sessions to open with the company's centrally deployed guidance, without the assorted instruction files found in repositories and home folders.

Claude Code's **Project instructions** setting (v2.1.277 or later) has the value `managed-only` for this. At launch Claude loads only the managed `CLAUDE.md` and auto memory, the notes that Claude writes for itself. Project, local, and user `CLAUDE.md` files, `.claude/rules/` files, and every `AGENTS.md` are excluded. A developer can pick the value in `/config`, or Kwame can place it in managed settings:

```json
{
  "pluginConfigs": {
    "cc-plugin-agents-md@builtin": {
      "options": { "instructionFiles": "managed-only" }
    }
  }
}
```

That plugin ID needs v2.1.285 or later; earlier versions use `agents-md@builtin`. The exclusion isn't total: a subdirectory's `CLAUDE.md` and `.claude/rules/` files, and path-scoped rules, still load on demand.